Amara, the IT administrator at an engineering firm, wants several hundred staff to use a document service from Claude. She would rather not send a walkthrough explaining how to click through an approval page, and she asks the vendor whether the firm can connect everyone itself.

The feature that fits is auto-connect, also covered under the name Enterprise Managed Auth. Ordinarily, each user of an OAuth connector signs in to the service with their own account and approves access on a consent screen. With auto-connect, an organization connects its users with an identity assertion, a signed statement about who the user is, instead of that interactive OAuth consent step. The assertion is signed either by the organization's identity provider or by Claude.

The vendor has a part to play: the authorization server behind its remote MCP server needs to support auto-connect by accepting these identity assertions.